Listing BYOC SIP trunks in Zoom Phone uses `phone:read:list_sip_trunks`, and listing SIP groups uses `phone:read:list_sip_groups`. For ported numbers there are two read scopes: `phone:read:list_ported_numbers` for the list and `phone:read:ported_number` for the details. Each of these granular OAuth scopes is written with `:admin` or `:master` at the end. The Zoom plugin in anthropics/knowledge-work-plugins files these endpoints under Zoom Phone Settings in its reference `granular-scopes.md`.